Limiting an AI agent to operating hours, so that nobody can exploit it outside them, requires an authorization system that considers the context of a request. Time is one attribute such a system weighs; location, data sensitivity and risk score are others, and permissions shift dynamically as the context changes. Anthropic's guide "Zero Trust for AI agents" sets this approach as the permission model for Enterprise, its middle tier, under the name attribute-based access control (ABAC) with context-aware policies.